The Darwinbox MCP server, which lets Claude work in the Darwinbox HR platform, does not offer the same tool set to everyone. Its Claude marketplace listing says the available tools depend on two things that the user's organization has enabled for that user: the Darwinbox modules and the tool visibility configuration. A tool named in the listing may therefore be unavailable to a particular person.